Week-long chat threads in a garden-planning app ran up more consultations with the expensive model than expected, even with `max_uses` set. The developer went looking for a per-thread limit and found none.

The advisor tool (beta on Claude's Messages API, header `advisor-tool-2026-03-01`) lets an executor model consult an advisor model. Its `max_uses` parameter caps a turn, and there is no built-in cap for a whole conversation. The app has to keep its own tally and stop sending the tool at the ceiling. In Python:

```python
advisor_calls += sum(b.type == "advisor_tool_result" for b in response.content)
if advisor_calls >= 8:
    tools = [t for t in tools if t["name"] != "advisor"]
```

Old `advisor_tool_result` blocks can stay in the history. Keep the beta header, and keep the tool while a call is pending. If the history has thinking blocks, the request can get a 400 error unless `thinking.block_binding.prefix_mismatch_behavior` is `"drop_block"` (beta header `thinking-binding-controls-2026-08-01`).